**Identifying a project document and its creation time**

Two values tell a caller which project document came back and when it was created. In the Claude API's Compliance API, the response to `GET /v1/compliance/apps/projects/documents/{document_id}` gives the creation timestamp as a date-time string like `2025-03-12T18:22:41.123456Z`, under the key `created_at`. The tagged identifier of the document, such as `claude_proj_doc_01Qr8StUvWxYzAbCdEfGhJjK`, sits under the top-level key `id`.